To learn whether a meeting chat message went out, the Zoom plugin's Windows Meeting SDK example in anthropics/knowledge-work-plugins captures the status code from the send call and compares it with `SDKERR_SUCCESS`. A match is treated as meaning the message was sent; the private-message function, for instance, then prints "Private message sent". That status code has type `SDKError`, and it is the return value of `SendChatMsgTo`, the `IMeetingChatController` method that accepts an `IChatMsgInfo*`.

```cpp
SDKError err = g_chatController->SendChatMsgTo(msgInfo);
if (err == SDKERR_SUCCESS) {
    std::cout << "Private message sent" << std::endl;
}
```